After a retailer's results come out, an analyst has summarized the quarter but left his forecasts untouched, and management said nothing about the year ahead. He wonders whether the note is finished. By the best-practices guide of the earnings-analysis skill, in the earnings-reviewer plugin of Anthropic's anthropics/financial-services repository, it is not.

The guide says an earnings update must provide updated forward estimates, and it lists failing to update them as a common mistake. Estimates are required for both the current year and the next year, with old vs. new figures clearly shown and an explanation of what changed and why.

Guidance, meaning the company's own outlook, is handled in one of two ways. If it is provided, changes should be analyzed and quantified. If there is none, as in his case, the report should explicitly note that.